**Q:** Invoice totals from `claude-opus-5-6` are right nearly every time, then one is off. My prompt ends with "reply with the total only" and effort is `medium`. What's going on?

**A:** You have hit a known pattern. When Claude Opus 5.6 is asked for only a number at `low` or `medium` effort, it occasionally skips steps and miscalculates. Your setup meets both conditions: a number-only instruction and one of those two effort levels.

With adaptive thinking, Claude decides per request whether to reason, and no effort level guarantees that it will. The way to prevent these errors is to have the model work out the calculation, rather than asking it for the bare figure alone.